In Code Review, the managed service in which Claude reviews GitHub pull requests, two roles control the review settings: an Owner or a Claude Ship admin. For each repository, that person decides when reviews run and how thorough they are. Because these controls apply per repository, two repositories in the same Claude organization can be set up differently.